**Q: Two of our linked organizations return different rows from the Compliance API settings endpoint. My dashboard defaults any absent setting to `false`. That's safe, right?**

It isn't, and the dashboard will misreport those settings. The rows returned by the effective organization settings endpoint (`GET /v1/compliance/organizations/{org_uuid}/settings`) vary from one organization to another. A row is left out when that organization's administrators cannot change the setting, either because Anthropic policy controls it or because it isn't available to the organization.

An absent row should be read as "not controllable by this organization's administrators". It does not mean "off", so display it as a separate state.